Sometimes a legitimate MCP server has a hostname that resolves to an address outside RFC1918 private space. The proxy in an MCP tunnel on Claude Platform, a research preview feature, refuses to dial it by default. The remedy is an entry in the proxy's `upstream.allowed_ips` list, using the narrowest CIDR covering the address, along with the private ranges still needed, since the list overrides the default. You can recognize this situation by the proxy log line `IP validation failed: <ip> is not a private address`.